A climbing gym's route-tracking app runs on a small machine behind an ordinary office router that accepts no incoming connections. The developer wants an agent's scripts to run there and begins pricing a tunneling service so that Anthropic could reach the box.

No tunnel is required. In Claude Managed Agents self-hosted sandboxes (beta), the machine runs an environment worker, a process that polls the `self_hosted` environment's work queue for sessions. The worker needs only outbound HTTPS.

For the prebuilt worker in the `ant` CLI, check two host requirements: the operating system is Linux or macOS, and Bash exists at exactly `/bin/bash`. With `ANTHROPIC_ENVIRONMENT_KEY` and `ANTHROPIC_ENVIRONMENT_ID` exported and `/workspace` created, a Linux host starts it like this:

```bash
ant beta:worker poll --workdir /workspace
```

It keeps polling until it is stopped.